**I expected the prompt text to be a simple string argument somewhere. What shape does user input take in Claude Managed Agents with TypeScript?**

User input is an event that you send to an existing session. Call `client.beta.sessions.events.send` with the session ID and an `events` array. The event has the type `user.message`, and its `content` is an array of blocks, with your words inside a `text` block:

```typescript
await client.beta.sessions.events.send(session.id, {
  events: [
    {
      type: "user.message",
      content: [{ type: "text", text: "Review the auth module" }],
    },
  ],
});
```

`session` is the object returned by `client.beta.sessions.create`. Open the event stream before this call, since the stream delivers only events that occur after it opens. If the job is one checkable deliverable, start it with `user.define_outcome` instead of `user.message`, and never send both as the kickoff.